**Fetch and list, never alter: responses under EFS review**

One prefix in a customer-held Amazon S3 bucket for Enterprise Frontier Safeguards (EFS) is open to the review role for downloads (`s3:GetObject`) and name listings (`s3:ListBucket`) only. The role's policy has no statement to put an object there, delete one or list versions. A session whose `aws:SourceIdentity` is `anthropic-efs-review-removal` loses even the read and list access. The review-only Terraform copy grants that access through `ReviewReadsCasesAndResponses` and `ReviewListsCasesAndResponses`, and the prefix is `review-responses/*`.